Claude for Financial Advisors, the Anthropic plugin for Claude Cowork, lists connectors for research and client context. BlackRock brings Advisor Center's portfolio analytics, model portfolios and investment research resources. Capital Group, Franklin Templeton, Invesco, MSCI and Vanguard bring research, fund information or analytics. Wealthbox, Zocks, Jump and Nevis supply client records and meeting context. FINNY, a growth and prospecting platform, connects campaign results and prospect lists.